**Accepted and rejected Claude Code tool proposals in the Analytics API**

How often tool proposals in Claude Code were accepted or rejected is recorded in the Claude API's Analytics data as a pair of numbers per tool type:

```
accepted_count: number
rejected_count: number
```

The first counts accepted proposals and the second counts rejected ones. For one tool type, the pair forms an `AnalyticsToolActionCounts` object. The per-tool breakdown across Claude Code file modification tools is the `AnalyticsToolActions` object.